Three pieces make up a failed response from the Compliance API. The status code falls outside the 2xx range. The body is JSON, with an `error` object that gives a `type` and a `message`. The headers carry an identifier whose value belongs in any escalation to support, under the name `request-id`. This three-part layout was not designed separately for the Compliance API; it is the standard error format of the Claude API.